Section 14 of GPLv3, the GNU General Public License version 3, sets out which license version a licensee may follow. When a program specifies that a certain numbered version "or any later version" applies, the licensee has the option of that numbered version or any later one published by the Free Software Foundation. When a program gives no version number, any version the Foundation has ever published may be chosen. The license is reproduced in THIRD_PARTY_NOTICES.md in anthropics/skills.